Problem Inversion Strategies, a reference in the scientific-problem-selection skill of Anthropic's Bio-Research plugin, rests on the principle "Turn a problem on its head" and offers three ways to do it. The first is to unfix parameters. The second applies when goal A cannot be achieved and says to achieve a comparable goal B. The third is summed up in the phrase "I have the answer; what is the question?"